**Q: Isn't the flood of scientific papers that FutureHouse worries about mostly an annoyance, with no real effect on research outcomes?**

Anthropic's case study on FutureHouse, a nonprofit that builds Claude-powered research agents, says otherwise: it describes the literature bottleneck as having tangible consequences and names three. Graduate students delay their research to carry out literature reviews that take months. Drug development teams unknowingly repeat approaches that have already failed. Breakthroughs that would come from crossing disciplines remain undiscovered. The case study adds that the challenge intensified as biological techniques generated exponentially more data while publication volumes skyrocketed. FutureHouse was founded to break through that barrier.